**Q: In the session-report page, I take it the tables and bars are drawn automatically from embedded data, and Claude doesn't fill each table by hand. Correct?**

Correct. In Anthropic's session-report skill, which reports on Claude Code usage, the HTML template contains this element:

```html
<script id="report-data" type="application/json">
```

The skill tells Claude to replace that element's contents with the full JSON produced by the bundled analyzer, `analyze-sessions.mjs`. The page's own JavaScript reads that blob and automatically renders the hero total, all the tables, the bars and the drill-downs. Claude's step for those parts of the page is to embed the data.